**Q: I'm starting a Windows app on the Zoom Video SDK and the build keeps breaking. Does anything in Anthropic's GitHub repositories cover this?**

Yes. Anthropic's knowledge-work-plugins repository on GitHub has a Zoom plugin at `partner-built/zoom-plugin`, a Claude plugin for planning, building and debugging Zoom integrations. Its `video-sdk` skill includes a Build Errors Guide, found at `skills/video-sdk/windows/troubleshooting/build-errors.md` inside the plugin. The guide lists common build errors with the Zoom Video SDK for Windows and how to fix them. Each error entry gives a symptom, a cause and a fix, covering messages such as a missing `uint32_t`, an unresolved `CreateZoomVideoSDKObj` symbol and a missing `sdk.dll`. The guide also covers header include order, Visual Studio project settings and running MSBuild from Git Bash.